**Fixing a request that fails over a thinking budget**

To get extended thinking working again after Claude Sonnet 5.5 (`claude-sonnet-5-5`) returns a 400 error for a manual token budget, make two edits to the Python `client.messages.create` call. First, remove `"type": "enabled"` and `budget_tokens`, and switch the thinking type to adaptive, in which the model decides how much to reason. Second, express the desired depth of thinking as an effort level, which goes in `output_config`.

```python
# Before: 400 error
thinking={"type": "enabled", "budget_tokens": 1024},

# After
thinking={"type": "adaptive"},
output_config={"effort": "high"},
```